Accenture is listed on the Claude Marketplace as a Global Premier service partner. It calls itself a global professional services leader that helps enterprises reinvent with AI, cloud and digital technologies. Accenture puts its workforce at 779,000 people and says it creates measurable value through strategy, consulting, technology and operations worldwide.